**Storing files without a bucket on Docker Compose**

A Docker Compose deployment of self-hosted Claude Managed Agents can keep files for the preview Files API in a directory. The host needs 1 GiB of memory to spare for this. Add the following setting to `compose.config.yaml`:

```yaml
files:
  store: {backend: directory, directory: {path: /srv/files}}
```

Every stored file is lost if someone runs `docker compose down -v`, since that command removes the place where the setting stores them: the stack's `files` volume.